Spending build credits, publishing to a public URL and running write or schema-altering SQL are three actions that call for the user's confirmation when Lovable apps are handled from Claude Code. In each case a prompt appears first, asking the user to confirm the action. The listing on claude.com calls these safety prompts and says they are built into the Lovable plugin.